**Q: Self-hosted Claude Managed Agents on Kubernetes: which setting opens the network path from the sandbox side to my servers?**

That setting is `egress.cmaServer`, in `cma-values.yaml`, the values file for the `cma-sandboxes` Helm chart. The servers come from a separate chart, `cma-server`, and run in their own namespace, while the dispatcher and sandbox pods run in the namespace `cma`. The block identifies the server pods by namespace and label and gives their port:

```yaml
egress:
  cmaServer:
    pods:
      namespace: cma-server
      matchLabels:
        anthropic.com/role: server
    port: 8400
```

Here the namespace is `cma-server`, the label is `anthropic.com/role: server`, and the port is 8400. The snippet shows only this part of `egress`. In a full file, it sits beside `egress.mode`, which sets what sandboxes can reach.